Claude Code on the web, which runs coding sessions on Anthropic-managed cloud infrastructure, did not launch with a separate rate limit. Anthropic's announcement of October 20, 2025 stated: "Cloud-based sessions share rate limits with all other Claude Code usage." At that time the feature was a research preview for Pro and Max users, and it has since been renamed cloud sessions.